`seedance-2.0-i2v`, the Seedance 2.0 Image-to-Video model, is never "simpler" enough to be chosen silently over `seedance-2.0-r2v`, according to the QuickDesign skill. The skill states there is no scenario that justifies it. Its reasoning is that R2V, the reference-to-video model, cleanly accepts a single `--reference-image`, and from the user's perspective that flag works exactly like the `--image` flag that i2v takes.